**Q: Claude made a bunch of files for me in one of my project's threads. If I free up space and that old thread gets deleted, do the files disappear with it?**

That depends on your setup and version. In Claude Desktop on third-party (3P), where project chats are on and the app is version 20.10192.0 or later, the **Storage** window first copies the files that Claude made in a project's thread to the project's folder, and only then deletes the thread. If the window can't copy the files, it keeps the thread.

The **Storage** window is where you free up disk space that your sessions use. It deletes inactive chats and tasks even in a project that is in use, except pinned sessions, and you can't undo those deletions.